Before moving a legal-drafting helper to a different Claude model, a contract engineer named Wen wants to know whether that model can think before answering, and which thinking settings his requests may use.

The Claude Models API gives thinking capability details in the `ThinkingCapability` object, which has two fields. The first, `supported`, is a boolean that says whether the model supports thinking. The second, `types`, is a `ThinkingTypes` object that lists the supported thinking type configurations under four keys:

- `adaptive`
- `between_tools`
- `disabled`
- `enabled`

Each key holds a `CapabilitySupport` object with its own `supported` boolean. Wen reads the top-level `supported` for the overall answer, then looks inside `types` at the key that matches the thinking type his helper sends.